# State across tool calls in MCP

Version 2026-07-28 of the Model Context Protocol (MCP) specification has no protocol-level session. A server that exposes tools therefore cannot count on implicit per-connection state to link one `tools/call` request with the next. Many useful tools still need continuity: a shopping cart collects items over several calls, a browser context stays open between actions, and a database transaction spans multiple statements.

The recommended pattern is an explicit handle. One tool creates the state and returns an identifier for it, and the other tools take that identifier as an argument. A cart server shows the exchange, abbreviated here to the tool name, arguments and result:

```jsonc
// → tools/call
{ "name": "create_basket", "arguments": {} }

// ← result
{
  "content": [{ "type": "text", "text": "Created basket bsk_a1b2c3" }],
  "structuredContent": { "basket_id": "bsk_a1b2c3" }
}

// → tools/call
{
  "name": "add_item",
  "arguments": { "basket_id": "bsk_a1b2c3", "sku": "..." }
}
```

The work is split between two parties. The model is responsible for carrying `basket_id` from the first result into later calls. The server keeps the cart contents under that key and looks them up every time a call arrives.

MCP itself does not define handles. On the wire, `bsk_a1b2c3` is a plain string in one tool result and a plain argument in a subsequent call. The specification's advice about handles is non-normative guidance on tool design rather than a protocol requirement.

Part of that guidance concerns the form of the string: a handle should be opaque. An identifier that encodes the server's internal structure invites parsing or guessing, and an opaque one does not.